A plain-language description of whom to target has to become structured search parameters before Apollo.io can look for leads. Company size goes into `organization_num_employees_ranges`, industry keywords into `q_organization_keyword_tags`, job titles into `person_titles` and seniority levels into `person_seniorities`. A location is placed in `person_locations` or `organization_locations`. That mapping is defined in the first step of `sequence-load`, the skill in the partner-built Apollo plugin that bulk-adds leads to an outreach sequence.